So that an attorney can resolve a close privilege call without going back through the document cold, every uncertain entry carries two things: the precise question still open and the evidence pointing toward and away from privilege. This is the required content of the ⚠️ flag, the marker for entries that keep their designation pending attorney review, in the privilege-log-review skill of Anthropic's claude-for-legal litigation-legal plugin.